An engineer who builds internal tooling has three paragraphs describing a change he wants in the Model Context Protocol (MCP). A colleague tells him reviewers will expect more structure but can't say which headings. The list comes from SEP-1850, the MCP process proposal created 2025-11-20, which states what every SEP (an MCP proposal stored as a markdown file) must include below its header fields:

```markdown
## Abstract

## Motivation

## Specification

## Rationale

## Backward Compatibility

## Security Implications

## Reference Implementation
```

He copies these seven headings into his file and distributes his paragraphs among them, then writes the missing parts. The reference implementation deserves planning: it must be tracked through linked pull requests or issues and be complete before the SEP is marked `Final`. SEP-1850 is itself Final and preserved as a historical record, without later changes.